**Pause agent** is the console control for pausing an agent on a self-hosted Claude Managed Agents server without writing an HTTP request. You can use it if the console on your server shows risk detection and the agent is neither archived nor paused. Open the agent under **Agents**, check its ID in the URL, click **Pause agent**, and confirm.